Managers at a wholesale bakery see a short account of how Claude Sonnet 5 arranged the oven schedule, while the night crew's tablets show only the schedule. The developer fears that the two views need separate histories, and has begun trying to decode the long scrambled string in each reply to compare them.

Neither step is needed. On the Claude API, the thinking `display` value (`"summarized"` for managers, `"omitted"` for the crew) changes the visible text of a thinking block. The scrambled string is the block's `signature`, and it is the same for every `display` value. It holds the full thinking in encrypted form. The API reads it to verify that Claude wrote the block and to restore the reasoning on later requests. Because it is opaque, code shouldn't parse it or count on any particular length. Storing it and returning it untouched is all that the app has to do.